Code that parses times from Redshift Data API results should expect `YYYY-MM-DD HH:MM:SS[.ffffff]`, a layout that has no `T` separator. An offset is present for `timestamptz` columns, and no zone is given for plain `timestamp` columns. Semi-structured data from a `super` column likewise comes back as text, in this case a JSON string. Anthropic's claude-tag-plugins redshift-api reference places all of these values in the cell key `stringValue`.